Moderators of a multiplayer game rely on a bot with a `ban_player` tool. Its author marked the tool as script-only, removed the permission check from the handler, and wrote code that assumes every call comes from a script.

Both shortcuts are unsafe. In programmatic tool calling on the Claude API (code execution tool version `code_execution_20260120` or later), `"allowed_callers": ["code_execution_20260120"]` shapes how the tool is presented to Claude, and it is validated against `tool_choice`. A supported model such as `claude-sonnet-5-6` is strongly guided to respect it. The API, however, does not hard-block direct calls, so the field must not serve as a security boundary.

The handler should be ready for a direct `tool_use` block for any tool it defines. Such a block carries `"caller": { "type": "direct" }` rather than a code execution caller with a `tool_id`. The permission check belongs back in the bot's own code.